A student volunteer is building a sign-up form for a community choir, working from example code. She wants the hint under the password box to match the rule, and she wants to know which complaint appears first when several things are wrong.

The `register` method of the sample `AuthSystem`, shown as Claude Code's response in Anthropic's guide "Scaling agentic coding across your organization", works in a fixed order. It validates input first: email format by regex, then matching password confirmation, then password strength. Next it rejects duplicates:

```python
self._validate_registration_input(email, password, confirm_password)

# Check if user already exists
if self.db.user_exists(email):
    raise ValidationError("Email already registered")
```

Only after those checks does it hash the password and create the user. The password rule requires at least 8 characters, including an uppercase letter, a lowercase letter, a digit and a special character from `@$!%*?&`.